**Q: Looking for an Asia-wide routing option for Claude on Amazon Bedrock. Does one exist?**

There is none that spans Asia Pacific. For the Messages API on Claude in Amazon Bedrock (`bedrock-mantle`), the area has two geography options, JP and AU, which are inference profiles that route across the regions of one geography.

Tokyo (`ap-northeast-1`) and Osaka (`ap-northeast-3`) offer Global and JP. Sydney (`ap-southeast-2`) and Melbourne (`ap-southeast-4`) offer Global and AU. Tokyo and Melbourne additionally support direct single-region routing without an inference profile.

The remaining five regions offer only the Global type, which routes across all available regions: Seoul (`ap-northeast-2`), Mumbai (`ap-south-1`), Hyderabad (`ap-south-2`), Singapore (`ap-southeast-1`), and Jakarta (`ap-southeast-3`).